**Question:** Is there something built in for getting rid of Claude's thinking blocks automatically? If so, what's the exact identifier, because I keep misremembering it.

**Answer:** Yes, it's called thinking block clearing, and its identifier is:

```
clear_thinking_20251015
```

Anthropic added it on October 28, 2025 as an expansion of context editing, the feature that manages conversation context automatically and had launched in beta on September 29, 2025. Its purpose was automatic management of thinking blocks. The digits are an easy place to slip: the identifier ends in `20251015`, even though the addition was announced on October 28. Before that expansion, the initial context editing release supported clearing older tool results and tool calls.